**Which tools does the Areta plugin give Claude?**

Five tools appear on Areta's page in the Claude marketplace:

- `fetch_transcript`
- `get_live_context`
- `list_memory`
- `search_memory`
- `read_memory_notes`

Areta is a plugin that, by its own description, turns conversations captured with your wearable into memories you can return to and build on. Three of the five tool names contain the word "memory" (`list_memory`, `search_memory` and `read_memory_notes`), while the remaining two, `fetch_transcript` and `get_live_context`, refer to a transcript and to live context.